Oskar let his Claude API agent write its findings to a file after reading long municipal planning reports, expecting the token count to fall once the notes were saved. The count stayed just as high, and he suspects a bug.

This is expected with the memory tool (`memory_20250818`), which stores notes in a persistent `/memories` directory for later sessions. Saving notes does not shrink the current session's context window. In the Claude Cookbook context engineering tutorial (March 20, 2026), the first research session had memory enabled and still peaked at 171,935 tokens. Context stood at 168,218 tokens after four documents were read, then at 171,354 after the notes file was created.

To control growth within the run, Oskar needs tool-result clearing, which drops old re-fetchable tool results, or compaction, which distills the conversation into a summary. Memory stays useful for handing findings to the next session.